The message log of a birdwatching trip planner assumes strict pairs: one reply from Claude Opus 5.6, one set of tool results. Its Python code appends both unconditionally, and the pairing breaks whenever a turn ends with `pause_turn`, which happens when a server-side tool hits its iteration limit.

On the Claude API's Python tool runner, created with `client.beta.messages.tool_runner(..., stream=True)`, `runner.generate_tool_call_response()` returns the `tool_result` user turn that matches the assistant's turn. A paused turn has no such response. The mirrored history, which is the app's own copy of the messages, therefore takes the value only when it is not `None`:

```python
tool_response = runner.generate_tool_call_response()
if tool_response is not None:
    history.append(tool_response)
```

These lines run only after `stop_reason` has been confirmed as `tool_use` or `pause_turn`, because the call executes the tools.